A cron script on a laptop in São Paulo reminds an engineer each morning to trigger a safety review of his company's delivery-dispatch agents, which run on self-hosted Claude Managed Agents. He also converts the times in alert emails by hand.

Risk detection already follows a schedule. Its first check begins as soon as an administrator turns the feature on. From then on, a check runs every day, by default at 6:00 AM UTC. Checks never overlap, because only one runs at a time.

To move to local time, set `console.timezone`, which takes an IANA time zone and defaults to `UTC`, in the server's settings file:

```yaml
console:
  timezone: America/Sao_Paulo
```

After he applies the change, both the daily check and the times printed in emails use that zone. On Docker Compose or Kubernetes, this goes in the file rather than an environment variable.